Mythos 5.2, Mythos 5.1, and Mythos 5 are the Claude Mythos models that three platforms list for programmatic tool calling, which lets Claude invoke your tools from code in a code execution container. A developer reaches them by calling the Messages API on the Claude API, Claude Models on Google Cloud (Anthropic managed), or Microsoft Foundry (hosted on Anthropic). Claude Platform on AWS offers the feature for other models but does not list these three for it.